**"Wait before you deploy": the last step in adding an MCP tunnel CA**

Adding a certificate authority (CA) to a Claude Enterprise MCP tunnel closes with a pause of 1 minute. It follows the Owner's upload of `ca.crt` and the comparison of fingerprints. The pause exists because a new CA can take time to apply. Once the minute has passed, carry on with whatever task needed the CA, such as deploying a server certificate issued from it.